Members that `Data.define` or `Struct` generate are invisible to language servers, to Sorbet and to Steep. For that reason the `anthropic` Ruby gem builds its public value objects as ordinary classes whose readers are spelled out by hand, once in the Ruby code under `lib/`, once in the Sorbet files under `rbi/` and once in the RBS files under `sig/`. The repository's CLAUDE.md points to `Anthropic::APIRequest` and `Anthropic::APIResponse` as the examples of this style.